An application that must learn what a Claude Managed Agents session is doing can hold a connection open, ask on demand, or wait to be called. Holding a connection open means reading Server-Sent Events from `GET /v1/sessions/{id}/events/stream`. Asking on demand means fetching pages from `GET /v1/sessions/{id}/events`. Waiting to be called means webhooks, where your HTTPS endpoint receives POSTs from Anthropic. These are the three methods for receiving events: streaming, polling and webhooks.